Yoav Orlev, Base44's Head of Product, said in Anthropic's July 2026 customer story that "Fable has given us the confidence to make bolder moves with the business." Because the team knew it could trust Claude Fable 5 with complex tasks, Orlev had begun encouraging product managers and designers to build in parts of the platform that they were previously unwilling to touch for fear of breaking anything.